The `/v1/skills` endpoints form the Skills API, where developers create and upload their own Agent Skills for use with the Claude API. Once uploaded, a custom Skill is treated like a pre-built one: list its `type` and `skill_id` in `container.skills`. It executes in the sandboxed container of the code execution tool, which must be part of the request. That container has no network access and does not allow packages to be installed at runtime.